Two developers at a property management firm both write tenant-handbook notes through the Claude API. One saves to `/Buildings/elm-street.md`, the other to `/buildings/elm-street.md`, and each assumes they are working on the same document.

They are not. In a Claude API memory store, a beta feature that holds text documents called memories, paths are case-sensitive, so a capital `B` and a lowercase `b` name different locations. Paths are also hierarchical: slash-separated segments group documents the way `/projects/foo/notes.md` places `notes.md` under `projects` and `foo`. And a path is unique within its store, so one store holds only one memory at any exact path.

The pair agree on lowercase paths organized by building, such as `/buildings/elm-street/handbook.md` and `/buildings/oak-court/handbook.md`, and their code lowercases the `path` value before sending it to `POST /v1/memory_stores/{memory_store_id}/memories`.